**My pipeline marks a Claude Managed Agents run as "no output" whenever the file list is empty at idle time. It misfires occasionally. Is that logic sound?**

Not quite, because it ignores indexing lag. After a session emits the `session.status_idle` event, its output files take roughly 1-3 seconds to appear in `files.list`. A listing made inside that window can come back empty even though the agent did write files to `/mnt/session/outputs/`. Retry once or twice before drawing a conclusion. In TypeScript:

```typescript
import { setTimeout as sleep } from "node:timers/promises";

const list = () =>
  client.beta.files.list({
    scope_id: session.id,
    betas: ["managed-agents-2026-04-01"],
  });

let files = await list();
for (let i = 0; i < 2 && files.data.length === 0; i++) {
  await sleep(1500);
  files = await list();
}
```

The 1,500 ms pause is only an example value. Remember that mounted input files appear in this list too.